**`PermissionRequestHookSpecificOutput` (Claude Agent SDK, Python)**

`PermissionRequestHookSpecificOutput` is the event-specific output for `PermissionRequest` hooks, which let callbacks handle permission decisions programmatically. It has exactly two fields, and both are required: `hookEventName`, set to `"PermissionRequest"`, and `decision`, typed `dict[str, Any]`. Unlike output types such as `StopHookSpecificOutput` or `PreToolUseHookSpecificOutput`, it defines no `additionalContext` field.

```python
class PermissionRequestHookSpecificOutput(TypedDict):
    hookEventName: Literal["PermissionRequest"]
    decision: dict[str, Any]
```